# Worked example: keeping custom tools in their own files with `ant apply`

A team declares a Claude API agent in `agents/reviewer.md` and syncs it with `ant apply` (`ant` CLI 1.30.0 or later). They want a custom tool that reports CI status, with its schema stored outside the frontmatter.

First they write the tool definition as `agents/tools/get_ci_status.json`:

```json
{
  "type": "custom",
  "name": "get_ci_status",
  "description": "Get the CI status of a pull request",
  "input_schema": {
    "type": "object",
    "properties": {
      "pull_request": {
        "type": "integer",
        "description": "Pull request number"
      }
    },
    "required": ["pull_request"]
  }
}
```

Then the agent file points at the directory with a glob:

```markdown
---
name: Code reviewer
model: claude-opus-5-6
tools:
  - type: agent_toolset_20260401
  - ./tools/*.json
skills:
  - ../skills/*
---

You review pull requests for correctness, security, and readability.
```

The two globs do different jobs. Under `tools`, a path or glob names YAML or JSON files, and their contents are inserted into the list where the glob stands. Each file may hold one tool or a list of tools. Under `skills`, the glob references resources: every skill that it matches is included, and other matches such as a README are skipped. Either glob causes an error if it matches nothing.

The `tools/` subdirectory is deliberate, because `ant apply` refuses to insert a file that it would also read as an agent. While walking a directory, the command takes a file's kind from the first rule that matches: a top-level `type` field, then the directory that the file is directly in (`agents/`, `environments/`, `memory_stores/`, `deployments/` or `vaults/`), then a name that begins with the kind, like `environment_staging.md`. A file in `agents/tools/` is not directly in `agents/`, so the directory rule does not make it an agent.